Model support for `async_tools`, the Claude Managed Agents setting that lets an agent work while tool calls run, is checked at two points for a scheduled deployment. The first is when the setting is turned on. The second is when the deployment's agent is changed while the setting is on. It is the same model check that the API applies when a session is created with async tools.